Two situations leave an Enterprise organization without Claude's browser extension even though the Enterprise default is on. Either the organization disabled it earlier, or the organization has enabled HIPAA, in which case the extension is kept off until an Owner switches it on. The setting for this extension, Claude in Chrome, is under Organization settings > Claude in Chrome.